**Briefing: Claude Tag transcripts in the Compliance API**

*What changed.* Anthropic's changelog entry of November 3, 2026 announced that the Compliance API returns Claude Tag sessions. The coverage is transcripts of Claude Tag sessions that were started in Slack, and it was released as a beta.

*Who can use it.* The beta is for Claude Enterprise organizations. Anthropic lists Slack as the surface, Enterprise as the account type, and Security and Legal as the departments that the feature is meant for.

*Where the data comes from.* The transcripts are returned by the Compliance API's remote session endpoints. Sessions on a self-hosted runner pool are included in what those endpoints return, so a Claude Tag session started in Slack is covered in that case as well.

*What it means for a review.* Anthropic describes the effect in these words: "What people hand to Claude in Slack can be part of the same compliance review as their chats and Cowork sessions." A security or legal team can therefore consider three kinds of activity within one compliance review:

- chats
- Cowork sessions
- Claude Tag sessions started in Slack

*Conditions to keep in mind.* Three qualifiers limit the announcement. The feature is in beta, it applies to Claude Enterprise organizations, and the Claude Tag sessions that it describes are those started in Slack.